Every message sent to a deployed copy of the Claude Managed Agents × CopilotKit finance assistant quickstart spends the owner's API credits, and the runtime endpoint has no auth. Before the app is shared, its README recommends putting auth in front, keeping the URL private, or restricting which origins are permitted. That restriction is a comma-separated list of CORS origins, which defaults to allowing all and is set through `ALLOWED_ORIGINS`.